**Q: I figure a sandbox does more than keep the agent contained. Doesn't it also help cut down on findings that aren't really exploitable?**

Yes. Anthropic's May 27, 2026 guide "Using LLMs to secure source code" names proving exploitability as a second purpose of the sandbox, alongside protecting your systems. In static scanning, the model reads code and hypothesizes what might break, but it cannot test whether a path is reachable or whether a compensating control exists. It may therefore flag unexploitable code-correctness bugs that you don't care about. Anthropic reported that when teams built a sandbox where the agent could compile code, run tests, and detonate a proof of concept, non-exploitable findings dropped significantly.